Closing the wrong terminal, Andre ended the Claude Code process he had been steering from his phone. He wants the same session back, and he wants to see which of his other sessions are still connected.

Remote Control, the feature that connects a session to other devices, has a flag for the first part. Claude Code 2.1.229 (August 12, 2026) documented this command for resuming the most recent Remote Control session:

```
claude remote-control --continue
```

For the second part, the same release changed `ListAgents`, the tool that lists sessions. It began marking disconnected Remote Control sessions as `offline` and labeling the user's cloud sessions as `cloud`, so Andre can tell the kinds apart in the list.